# Anthropic's Seven Brand Colors in the `brand-guidelines` Skill

A skill is a set of custom instructions that extends Claude's capabilities in one domain. The `brand-guidelines` skill, shown as an example in Anthropic's November 19, 2025 article "How to create Skills: Key steps, limitations, and examples", records Anthropic's palette as seven hex color codes in two groups: four main colors and three accents.

The main group covers text, backgrounds and secondary elements. Dark, `#141413`, serves for primary text and for dark backgrounds. Light, `#faf9f5`, is its counterpart, used for light backgrounds and for text placed on dark ones. Two grays complete the group: Mid Gray, `#b0aea5`, is for secondary elements, and Light Gray, `#e8e6dc`, is for subtle backgrounds.

The accent group is ranked. Orange, `#d97757`, is the primary accent. Blue, `#6a9bcc`, is secondary, and Green, `#788c5d`, is tertiary. The skill assigns accents to non-text shapes and cycles through them in the order orange, blue, green.

| Group | Name | Hex code |
|---|---|---|
| Main | Dark | `#141413` |
| Main | Light | `#faf9f5` |
| Main | Mid Gray | `#b0aea5` |
| Main | Light Gray | `#e8e6dc` |
| Accent | Orange | `#d97757` |
| Accent | Blue | `#6a9bcc` |
| Accent | Green | `#788c5d` |

Anthropic's article points to this exactness when it explains what makes the skill strong. Hex codes, along with font names and size thresholds, are the article's examples of precise, actionable information that Claude doesn't inherently have. The article also praises the skill's description, which tells Claude both what the skill does and when to trigger it.